**Q: Our MCP SEP got accepted, so it's in the next spec release, right?**

Acceptance alone isn't enough. SEP-3398, the Model Context Protocol release-cycle proposal accepted 2026-10-14, requires a release-bound SEP (MCP proposal) to be Final and merged by soft freeze, the readiness deadline before stabilization. That gives SDK maintainers a concrete specification to implement and test. If merely accepted designs entered stabilization, specification text or conformance work would compete with bug fixes. SDK implementation begins after acceptance, and this early work reduces the risk, but finalizing a SEP doesn't depend on every SDK having implemented it. A proposal that is unfinished at the deadline moves to a later cycle.